**Q: Connector added in Claude Desktop, add-on installed in Blender. How do I get them talking?**

Start the connection from the Blender side:

1. Open your Blender project.
2. Go to Edit > Preferences > Add-ons.
3. Find the BlenderMCP tab and enable it or click 'start MCP server'.

MCP stands for Model Context Protocol, the open standard that Claude's Blender connector is built on. Adding the connector in Claude Desktop and installing the add-on are one-time jobs, but starting the connection is something you do inside Blender each time you work. With it running, Claude can read and work with your open scene through Blender's Python API.